**The `Read`, `Edit`, `Bash`, `Glob`, `Grep` tool set in the Claude Agent SDK**

`Read`, `Edit`, `Bash`, `Glob` and `Grep` are the five tools that give a Claude Agent SDK agent full automation. The set combines the read-only analysis tools (`Read`, `Glob`, `Grep`) with `Edit` for modifying code and `Bash` for running terminal commands. Passing it as the `tools` option limits the agent's built-in tools to these five. Listing it in `allowedTools` (`allowed_tools` in Python) pre-approves them instead, and other tools stay callable subject to the permission mode.